Tracking time, expenses and mileage, managing recurring billing, and opening accounts receivable, accounts payable and financial reports are billing tasks that one Claude plugin says it covers. The same plugin also lists finding clients, reviewing invoice statuses and payment records, and creating draft invoices and estimates. These are the key features given in the marketplace listing for BillingMart's MCP server.